`runRenderingContext` is the Zoom Apps SDK method that a Zoom App calls to enter immersive mode, the Layers API mode that replaces gallery view with a custom layout. The Zoom plugin's guide passes `view: 'immersive'` and `defaultCutout: 'person'`; the `person` cutout removes backgrounds via AI segmentation. The guide notes that Team uses the person cutout and Presentation uses rectangle. Its counterpart, `closeRenderingContext`, exits the mode.

```javascript
await zoomSdk.runRenderingContext({
  view: 'immersive',
  defaultCutout: 'person'  // Removes backgrounds via AI segmentation
});

// Exit
await zoomSdk.closeRenderingContext();
```